On a Windows desktop at a print shop, a quoting script can't find any Claude API credentials, even though its author signed in a few minutes ago. He did the sign-in from his Linux terminal and then launched the script from the ordinary Windows side.

That split is the cause. On Windows, the `ant` CLI (the Claude Platform command-line tool) can be installed inside Windows Subsystem for Linux, known as WSL, with the curl command:

```bash
curl -fsSL https://platform.claude.com/install/ant.sh | sh
```

Signing in follows with:

```bash
ant auth login
```

Anyone who signs in with the CLI inside WSL should also run their code inside WSL, so that the code finds the sign-in. He moves the quoting script's run into the WSL terminal, where the SDK uses his credentials automatically unless `ANTHROPIC_API_KEY` is set.